**`@beta_async_tool` for Managed Agents custom tools**

`@beta_async_tool`, imported from the `anthropic` Python package, turns an async function into a tool for the async session tool runner, the beta helper that executes allowed custom tool calls in Claude Managed Agents. The function must carry the same name as the custom tool declared on the agent. The example implements a tool named `run_tests`.

```python
from anthropic import AsyncAnthropic, beta_async_tool

@beta_async_tool
async def run_tests(test_path: str) -> str:  # named as on the agent
    return "All 42 tests passed."
```